**Prerequisites of clinical-note-extract**

The clinical-note-extract skill in Anthropic's anthropics/healthcare repository lists one prerequisite: connectors for whatever `check.via` values the extraction schema names. A field's `check` describes how the validation step verifies it, and for a terminology check `via` identifies the connector that performs the lookup. A missing connector does not block extraction. The fields that depend on it stay unvalidated, and the report names them.